Before filling in any access form, the lead of a podcast-hosting platform wants to know whether its current stack can let customers' Claude agents sign in as themselves. Its MCP server is public on port 8443, and its OAuth gateway demands a client secret on every token request.

Both need to change before the platform can accept workload authorization grants, the beta, by-request Claude Managed Agents feature in which Anthropic trades a signed JWT for an access token.

The MCP server must implement MCP authorization, use the streamable HTTP transport, and be reachable at a public `https` URL on the default port, which rules out 8443. The OAuth authorization server must accept JWT bearer token requests, as defined in RFC 7523, without client authentication. It must also let the team inspect the JWT's header and claims, since the grant is verified from those.